**List Review Notices: three hosts**

List Review Notices (`GET /v1/compliance/review/notices`) is a beta endpoint of the Claude API that returns the compliance review notices Anthropic has sent to the organizations an API key can reach. Besides the direct host, `https://api.anthropic.com`, it has request examples for two cloud routes: Claude Platform on AWS and Google Cloud (Anthropic managed). All three URLs end in the same path, `/v1/compliance/review/notices`, while the host and the way of authenticating differ. An Admin API key with the `read:compliance_review_cases` scope can call the endpoint.